**Q: I assumed my Anthropic key covers everything in the contextual embeddings notebook. Why is it asking about Voyage?**

Two services are involved. In the Claude Cookbook guide "Enhancing RAG with Contextual Retrieval" (September 13, 2024), the Python class `ContextualVectorDB` uses Anthropic to generate each chunk's context and Voyage AI to create embeddings.

```python
def __init__(self, name: str, voyage_api_key=None, anthropic_api_key=None):
    if voyage_api_key is None:
        voyage_api_key = os.getenv("VOYAGE_API_KEY")
    if anthropic_api_key is None:
        anthropic_api_key = os.getenv("ANTHROPIC_API_KEY")
    self.voyage_client = voyageai.Client(api_key=voyage_api_key)
    self.anthropic_client = anthropic.Anthropic(api_key=anthropic_api_key)
```

Only `name` is required. A key that is not passed falls back to the `VOYAGE_API_KEY` or `ANTHROPIC_API_KEY` environment variable. Anthropic receives the full document text along with each chunk, and Voyage AI receives the chunk text with its generated context.